salesforce-ask is a skill included in Sales Analytics Agent, a plugin on the Claude marketplace. It guides Salesforce pipeline reviews. Its description says to use it for Salesforce MCP or CLI setup, and for exports, deals, demos, slippage, bookings, renewals, win rates and activity.